# Choosing how to change a skill in Claude Desktop for Claude for Government

A skill is a set of instructions (`SKILL.md`) with optional supporting files. The right way to change one depends on who owns it and which part has to change.

**Your administrators delivered the skill.** Ask them to make the change.

**The skill is yours and the instructions need changing.** Claude in Chat cannot edit a saved skill itself, so request a new version and apply it. Describe the change, then ask Claude to read the skill's `SKILL.md`, write the complete updated skill to a new file named `SKILL.md`, keep the skill's name, and show you the file. Read it, select **Save plugin** (**Save skill** on versions earlier than 19.39161.0) or **Update**, and confirm. The update can't be undone, and on Windows it needs Claude Desktop 4.16336.0 or later. The skill's other files stay as they are, which is also true if you upload a new `SKILL.md`.

**One supporting file has to be changed or deleted.** Open the skill in **Plugins > Skills** (**Customize > Skills** on earlier versions) and, in its three-dot menu, pick the item that begins with **Show in**. Open the highlighted folder and change or delete the file. Back in Claude Desktop, select **View > Reload** (F5 on Windows) and start a new chat.

**The whole skill should be replaced.** Upload a `.skill` or `.zip` file that holds several files. It replaces the skill entirely and deletes every file that it omits, so include each file you want to keep.